One million input tokens plus one million output tokens costs $24 USD on Claude Opus 5.5 ($4 input, $20 output). The same volume comes to $48 USD on Claude Fable 5.2, whose rates are $8 for input and $40 for output. One price is shared by this pair of models: reading a million tokens from the prompt cache costs $0.20 USD on Claude Opus 5.5 and on Claude Fable 5.2.